The Claude API's beta Delete Bundle Credential endpoint for Claude Tag has five error codes with HTTP status 403, each delivered in `error.details.error_code`:

- `api_key_scope_missing`
- `claude_tag_credentials_not_enabled`
- `claude_tag_writes_not_enabled`
- `compliance_configuration_restricted`
- `organization_level_scoped_api_key_required`

Of these, `claude_tag_credentials_not_enabled` means Bundle Credentials are not enabled for the organization, and an organization owner can then delete the credential in claude.ai.